Three habits coexist on a team building a car-manual question tool: Esra uses the `ant` CLI, Paolo uses the Java SDK, and Jin sends raw cURL requests. All ran `ant auth login`, yet only Jin's requests go out with no credential.

How the stored access token reaches the Claude API depends on the tool. The SDKs and the `ant` CLI locate it themselves. An SDK client created with no arguments uses it, and in Java, Paolo creates his client with `fromEnv()`.

cURL does no such lookup, so Jin adds this option to each request:

```bash
-H "Authorization: Bearer $(ant auth print-credentials --access-token)"
```

That command renews the token first when it has expired or is about to. Esra and Paolo have one thing to watch: when `ANTHROPIC_API_KEY` is set, the SDK and CLI use it and don't look for the sign-in.